**`programs.edc` is outside EFS tracking**

`programs.edc` plays no part when a platform tracks its customers in Enterprise Frontier Safeguards (EFS). On a Claude Platform user profile, this field reports Enterprise Data Controls, and a platform can't offer Enterprise Data Controls to its customers. The customer's EFS status and features are in `programs.efs`, which comes back when the profile is retrieved with `GET /v1/user_profiles/{id}`.